A team asking whether the `ant` CLI can do more than an Anthropic SDK, or less, is asking about capability, and capability is not what separates them: both call the same Claude API. The useful question is whether a call belongs in the repository, CI and terminal, or in application code. The first group is the control plane and suits `ant`. The second is the data plane and suits the SDK.